`client.beta.sessions` is the Python SDK namespace for Claude Managed Agents sessions, which are agent instances within an environment. The feature is in beta under the header `managed-agents-2026-04-01`. That beta is offered on the Claude API, Claude Platform on AWS, Claude Models on Google Cloud (Anthropic managed) and Amazon Bedrock. Bedrock carries a caveat: most of the standard session samples need changes there, and some parts don't apply.